An app under evaluation calls Claude through Foundry, and its eval needs both a runner and a model-based judge. Writing the judge with the first-party Anthropic API's client would break the rule that applies here: every call in the runner's code, grading calls included, follows the app's own provider. The same holds for Claude Platform on AWS, Amazon Bedrock and Vertex AI. The two provider-specific pieces to match are the client class and the model-ID format.